**Before deleting a channel with the Claude Tag API, why bother opening claude.ai? I can already see the channel's settings from my script. Also, will this destroy our Bundles?**

Your script doesn't see everything that removal deletes. A Slack channel has configuration that the Claude Tag API doesn't show, such as its own lists of plugins, skills, and channel managers. Removal deletes those too and can't be undone, so review the channel in claude.ai first.

Your Bundles are safe. Removal deletes the channel's Bundle attachments, along with its stored settings, but the Bundles themselves and their contents stay intact. The Claude Tag API is in beta and open only to Claude Enterprise organizations.